After a trial run on Claude Opus 5.6, the developer of a cookbook-indexing tool compares usage logs and suspects a bug. The chapters are the very ones that went through Claude Opus 4.5 last week, yet the token counts are higher.

This is a known difference between the models. Claude Opus 5.6 costs less per token than Claude Opus 4.6, Claude Opus 4.5 or Claude Opus 4.1, but the same text can take more tokens on Claude Opus 5.6. A bill depends on both the price of each token and the number of tokens, so the lower rate alone doesn't give the size of the saving.

For a sound estimate, the developer should discard the counts logged on Claude Opus 4.5, use the counts from the trial on `claude-opus-5-6`, and apply the Claude Opus 5.6 prices to those.